On Amazon Bedrock, a company that offers Enterprise Frontier Safeguards (EFS) to its customers isolates each of them in a separate Bedrock project, with EFS enabled on the project and off for the AWS account. That project is the Bedrock counterpart of a Claude Platform concept. Wherever Claude Platform instructions refer to an EFS-enabled workspace, the Bedrock platform uses the end customer's project.